# Planning worksheet: an agent that modernizes a legacy test suite

This filled-in worksheet covers a Claude Platform project in which an agent rewrites several hundred old tests, running them as it goes.

**1. How long and how complex is the job?** It spans many steps and many files. Complex, long-running agents are what Claude Managed Agents is for: it is a prebuilt agent harness on managed infrastructure, and Anthropic operates the tool loop and multiagent orchestration.

**2. Who tracks progress?** A Managed Agents session does, since sessions retain history and files. On the Messages API the team would manage the conversation history itself.

**3. Where does the agent's work execute?** In a sandbox, an isolated environment. Managed Agents accepts either an Anthropic-hosted Linux container or a self-hosted sandbox, and the team picks the hosted container. The Messages API would have required bringing one.

**4. Which model goes first?** Claude Opus 5.6. It is the suggested starting model for most workloads and targets long-running agentic coding and knowledge work.

**5. What would trigger a switch?** The team moves to Claude Fable 5.2, the model for demanding reasoning and long-horizon agentic work, if its evals on Claude Opus 5.6 at higher effort remain short of the goal.

**6. What would the switch do to token cost?** The estimate assumes 20 million input tokens and 3 million output tokens on either model.

- Claude Opus 5.6, at $4 and $20 per million: $80 + $60 = $140.
- Claude Fable 5.2, at $8 and $40 per million: $160 + $120 = $280, exactly double.

**7. Is there a precondition?** Any organization using zero data retention should check the data retention requirements before choosing Claude Opus 5.6 or Claude Fable 5.2.